"Can you attach the full request log to the public issue?" a maintainer asks the author of an open-source flashcard generator. The author can produce one easily: the Anthropic CLI's global `--debug` flag prints a command's HTTP requests and responses to stderr.

```sh
ant models list --format json --debug 2> trace.txt
```

Attaching the file unread is the risky part. `ant` redacts only a fixed list of request headers: `Authorization`, `X-Api-Key`, `Cookie` and a few others. Everything else prints in full. That includes request and response bodies, which may hold prompts, uploaded files or vault secrets. It also includes response headers and any other request header, such as the gateway token this author passes through `ANTHROPIC_CUSTOM_HEADERS`. He reads `trace.txt` line by line and removes that token before posting.